The mid-conversation tool changes beta on the Claude API removes the need for a conversation's tool list to stay fixed, according to Anthropic's changelog entry of July 24, 2026. Adding or removing a tool between turns leaves the prompt cache intact. Anthropic spells out the consequence for agents this way: "an agent can pick up a tool when a task needs it and keep the savings" that come from caching.